**Q: A colleague told me Anthropic described Opus 4.6 as a game changer for all of its customers when it promoted the Shortcut and Hex webinar. Did it really go that far?**

No, the claim is narrower than that. Anthropic's page for the on-demand webinar "Building Products on Claude Opus 4.6 — A Customer Success Story with Shortcut and Hex" says that Claude Opus 4.6 "changed the game" for some of Anthropic's startups. The statement covers some startups, which is a smaller group than every customer. It is also Anthropic's own characterization, made while introducing a session where Nico Christie of Shortcut and Olivia Koshy of Hex describe how their companies use Opus 4.6.